**Code review: a long-running chat helper on Claude Opus 5.6**

A developer submitted this Python call for a chat product in which users keep one conversation open for a long time. It uses threshold compaction, the beta Claude API feature that summarizes older context automatically at a token threshold.

```python
response = client.beta.messages.create(
    betas=["compact-2026-01-12"],
    model="claude-opus-5-6",
    max_tokens=1024,
    messages=messages,
    context_management={"edits": [{"type": "compact_20260112"}]},
)
```

**The feature choice is sound.** Long-lived, multi-turn chat is one of the two cases threshold compaction suits best, the other being tasks with heavy follow-up work such as tool use. The beta header and the edit type are both correct.

**The token limit must change.** `max_tokens` bounds the compaction summary as well as the reply. A value that is too small can leave the summary cut short or missing, and the API raises no error when that happens. Because Claude Opus 5.6 writes lengthy summaries, 1024 is far below the minimum of 16,000 for this model.

**The response is never stored.** The summary comes back in a `compaction` block, and the next request needs that block in its messages.

The revised version:

```python
response = client.beta.messages.create(
    betas=["compact-2026-01-12"],
    model="claude-opus-5-6",
    max_tokens=16000,
    messages=messages,
    context_management={"edits": [{"type": "compact_20260112"}]},
)
messages.append({"role": "assistant", "content": response.content})
```

Anyone porting this helper should note the name of the limit in other SDKs: Java and PHP call it `maxTokens`, while C# and Go call it `MaxTokens`.